**Q: Any Claude Managed Agents example of an agent learning a codebase it's never seen? And can I add files once the session is already running?**

`CMA_explore_unfamiliar_codebase.ipynb` in the anthropics/claude-cookbooks repository addresses both points. Claude Managed Agents is Anthropic's hosted runtime for stateful, tool-using agents, and this guided tutorial teaches grounding an agent in an unfamiliar codebase. The codebase contains a planted stale-doc trap, meaning out-of-date documentation placed there on purpose.

For your second question, the notebook's sidebar shows how to add resources to a session that is already running, using `sessions.resources.add`. The planted-trap fixtures that the guided tutorials read from live under the cookbooks' `example_data/` directory.